**Q: I've been reporting Claude Cowork user counts to leadership since the pilot. We're scaling now, so I assume I keep sending the same numbers?**

Change the emphasis. A Claude Cowork rollout is measured with three questions: are people using it, how deeply, and is it paying off? User counts answer the first. Once you are scaling, the third question deserves most of the attention, with a focus on the outcomes leadership cares about.

Present quantitative data together with qualitative examples, such as short case studies in which team leads illustrate real impact. Set a regular reporting cadence as well, for instance quarterly business reviews, so stakeholders stay informed as more teams join.